How a legal department writes to its board, who approves a reserve memo, and what subject line an escalation carries are matters of team convention, and Anthropic's litigation-legal plugin (claude-for-legal repository) asks about them at setup. The questions cover the format, tone and cadence of board or audit committee memos, the format and approver of reserve memos, and the email format, cadence and budget posture of directives to outside counsel. They continue with privilege conventions, legal hold, and escalation channel norms. Together they make up the in-house House style pillar of the `/cold-start-interview` skill.